`/start` is one of 15 explicit slash workflows in the Zoom plugin for Claude (`partner-built/zoom-plugin` in `anthropics/knowledge-work-plugins`). These workflows are commands that begin with a slash, and they are implemented as skills under the plugin's `skills/` directory. Given a Zoom app idea, `/start` routes the user to the right product and build path. The plugin's README gives this example:

```text
/start Build an internal meeting assistant that joins calls, extracts action items, and stores summaries
```